Enrichr MCP Server, Tianqi Tang's plugin for gene set enrichment analysis with the Enrichr API, carries the developer tier "Verified" in the Claude marketplace. The tier is a statement about the developer: the marketplace explains that "Verified plugins come from developers whose identity Anthropic has verified."